**Line width rule in slack-gif-creator**

slack-gif-creator, Anthropic's skill for animated Slack GIFs in anthropics/skills, tells Claude to always set `width=2` or higher for outlines and lines drawn with PIL. According to the skill, thin lines at `width=1` look choppy and amateurish. The rule serves its broader standard that a good Slack GIF should look polished, not like placeholder graphics. Its own rectangle example complies:

```python
draw.rectangle([x1, y1, x2, y2], fill=(r, g, b), outline=(r, g, b), width=3)
```